Claude Duet, Anthropic's proactive work agent, sends the user a short brief every morning. The brief may include priorities, overnight updates, and prep for the day's meetings, for example the proposal the user is meant to read, who will be on the calls, and a recap of the latest discussions. Claude Duet flags calendar conflicts ahead of time and offers to make adjustments. As the day goes on, it tells the user what is urgent and what can wait.